# Retrieving a vault credential in the Claude API (beta)

A vault in the Claude API is a container that holds credentials, and each credential inside it has its own identifier. The beta endpoint Retrieve a Credential fetches one of them:

```
GET /v1/vaults/{vault_id}/credentials/{credential_id}
```

Two path parameters locate the credential, and both are strings. The first, `vault_id`, identifies the vault that contains the credential. The second, `credential_id`, is the unique identifier of the credential being retrieved. Because both values are part of the path, a caller needs to know the vault as well as the credential.

The endpoint returns a `BetaManagedAgentsCredential` object, which represents a credential stored in a vault. One rule applies to this object in every response: sensitive fields are never returned. Retrieval therefore describes a credential without handing back its secret material.

Anthropic's example of a successful (200) response has nine top-level fields:

| Field | Value in the example |
|---|---|
| `id` | `"vcrd_011CZkZEMt8gZan2iYPQfSkw"` |
| `archived_at` | `null` |
| `auth` | an object |
| `created_at` | `"2026-03-15T10:00:00Z"` |
| `metadata` | an object |
| `type` | `"vault_credential"` |
| `updated_at` | `"2026-03-15T10:00:00Z"` |
| `vault_id` | `"vlt_011CZkZDLs7fYzm1hXNPeRjv"` |
| `display_name` | `"Example credential"` |

The response carries a `vault_id` field alongside the credential's own `id`, so the returned object names both the credential and the vault that holds it.